**What does Claude's syllabus map actually look like?**

*Before I try this with my econ course, can someone describe the output? Is it a table, an outline, something else?*

It is a graph drawn in the chat. In the Claude Academy example for an Intro to Macroeconomics course, Claude arranges the weeks by tier and runs arrows between topics such as Supply & demand, GDP & national income, Unemployment, Aggregate demand, Aggregate supply and AD-AS equilibrium. Each week carries one of three tags: locked, moderate, or flexible. Color reinforces the distinction, with locked weeks in one color and movable weeks in another. The tags are Claude's reading of standard textbook orderings and prerequisite logic, so check them against your own knowledge of the course.